**I set `HOST=0.0.0.0` like I do for every other dev server, and the MCP Inspector refuses it. Is non-local binding simply unsupported?**

It is supported, but binding all interfaces needs an explicit opt-in. The MCP Inspector refuses `HOST=0.0.0.0` unless you also set `DANGEROUSLY_BIND_ALL_INTERFACES=true`:

```bash
HOST=0.0.0.0 DANGEROUSLY_BIND_ALL_INTERFACES=true npx @modelcontextprotocol/inspector
```

Binding one specific non-loopback address, such as your machine's LAN IPv4 address, is allowed without that flag. The Inspector treats it as a single deliberate exposure, whereas `0.0.0.0` opens every interface at once. Either choice moves you off the default `127.0.0.1` binding, which is a security boundary because the backend spawns processes on your machine.